Several laptops at a university research lab refuse to start Claude Code, Anthropic's agentic coding tool, and on others some commands are suddenly restricted. Fatima, the lab's IT administrator, hasn't edited the configuration she distributes in a long while, so she can't see what she broke.

An old mistake in that configuration is worth suspecting. The Claude Code 2.1.345 changelog records a breaking change, in effect since 2.1.283: managed `sandbox` settings that hold an invalid value are no longer ignored. Such a value can restrict commands or stop startup, even though earlier versions passed over it.

To look for the cause, Fatima runs:

```bash
claude doctor
```

It lists most such values, not all of them. If the list comes back clean and the trouble remains, she still needs to read through the managed `sandbox` settings herself.